File delivery is the single channel for Safety Cases when a platform (a company that serves Claude to its own end customers) offers Enterprise Frontier Safeguards (EFS) on Amazon Bedrock. A Safety Case flags possible misuse found by automated review. Each one lands as a Case file under `review-cases/` in the EFS storage bucket and lists the flagged transcripts. For alerts that a new Case has arrived, the platform uses S3 event notifications, which take the place of the alert steps written for Claude Platform.